Assistant message prefill means ending the `messages` array with an assistant turn for the model to continue. On Claude Haiku 5.5, prefill returns an error, which is a breaking change from Claude Haiku 4.5. A Claude API request to Claude Haiku 5.5 must end `messages` with a user turn, so code that appends a final assistant message needs to change before migrating.